A freshly opened tab is first reported at its opening URL, such as `about:blank`, even if it redirects afterward; subsequent results carry whatever URL it has by then. In the Claude API's browser use tool (`browser_toolset_20260801`), that first report is a `tool_result` with `"toolset_name": "browser"`. Its `browser_state` block lists every open tab, marks the new one `active: true`, and includes exactly one matching state change, such as `"state_changes": [{"type": "tab_opened", "tab_id": "tab-3"}]`. Your application sends it after opening and activating the tab in response to `new_tab`, a call whose `input` is empty.